The session budget blocks further messages once it is reached in a Claude Managed Agents session with async tools (beta, header `managed-agents-2026-04-01`). A `user.message` event sent at that point is rejected with status 400. There are two fixes: raise the budget or remove it. When choosing a higher amount, remember that it is given in cents, so "500" is $5.